**We set up a new Claude Team organization after October 2026. Is memory on for our members automatically, and can I as owner disable it?**

Most likely it is on, and you can disable it. Anthropic's update says Claude's memory is on by default for members of most Team and Enterprise organizations created on or after October 31, 2026 (Pacific Time). One exception applies per person: a member who previously turned memory off using the same account keeps it off. Organizations created before that date see no change. As an owner, you can still turn memory off for the whole organization in Organization settings.